**Locating failures in a Claude Code trace**

A query for failed work in Claude Code's beta OpenTelemetry traces finds nothing if it checks the status of the turn-level or tool-level parent spans, because those end as `UNSET` in all cases. Failures show up in the status of the spans for a model request, a tool's execution, and a hook run. Those are the `llm_request`, `tool.execution`, and `hook` spans, the only ones that switch to status `ERROR`.